**Pyright and large codebases**

Pyright is Microsoft's static type checker for Python, available in Claude Code through the Pyright LSP plugin. The plugin's listing in the Claude marketplace says that Pyright is designed for performance and can efficiently analyze large Python codebases. This is the listing's own description of the tool, and it comes without benchmark figures or a stated codebase size.